**Q: I pointed a bare HTTP client at the Claude API with streaming and ran the body through a JSON parser, which choked. Isn't the response JSON?**

The body as a whole isn't a single JSON document. Over raw HTTP, without an SDK, a streamed Claude API response arrives as Server-Sent Events (SSE). Each event has an `event:` line that names the event type and a `data:` line that holds JSON:

```
event: content_block_stop
data: {"type":"content_block_stop","index":0}

event: message_stop
data: {"type":"message_stop"}
```

Parse the JSON from each `data:` line separately. The `type` field inside that JSON repeats the name on the `event:` line, so once a payload is parsed, your handler can branch on `type` to tell which event it is holding.